After a tool-call turn, the beta tool runner in the Claude API's PHP SDK ordinarily adds the assistant message and tool results to its history. To have it carry on from your own version of the state instead, call a setter during iteration: both `setMessagesParams()` and `pushMessages()` cancel that addition for the turn. For reading current values there is `getParams()`. The runner is built with named arguments and walked with `foreach`, here with an existing `$getWeather` tool.

```php
$runner = $client->beta->messages->toolRunner(
    maxTokens: 1024,
    messages: [['role' => 'user', 'content' => 'Describe the weather in Boston.']],
    model: Model::CLAUDE_OPUS_5_6,
    tools: [$getWeather],
    maxIterations: 10,
);

foreach ($runner as $message) {
    // Calling a setter here skips the automatic append.
}
```